**Questions and answers: transports and assessment in "Model Context Protocol: Advanced Topics"**

*Where does Anthropic's Claude Academy teach the transports of the Model Context Protocol (MCP)?*

The transports are taught in the course "Model Context Protocol: Advanced Topics". Of the three parts of that 11-lesson course, the middle one is named "Transports and communication". It sits between "Core MCP features" and "Assessment and next steps".

*Which transports does the course name?*

Two appear in the lesson titles: STDIO and StreamableHTTP. STDIO has one lesson, "The STDIO transport". StreamableHTTP has three: "The StreamableHTTP transport", "StreamableHTTP in depth", and "State and the StreamableHTTP transport".

*Is there anything in that part besides the transports themselves?*

Yes. The part opens with a lesson called "JSON message types", which is placed ahead of the STDIO lesson. Counting it, "Transports and communication" has five lessons.

*Which lesson deals with state?*

"State and the StreamableHTTP transport" does, and it is the last lesson of the part.

*Does the course test what a learner has studied?*

It does. The closing part, "Assessment and next steps", contains a quiz titled "Assessment on MCP concepts".

*What else is in the closing part?*

A completion badge is listed there, after the quiz.